**When a widget grows into a sub-app**

A developer adding in-chat UI to an MCP server may find one iframe taking on several jobs until it amounts to a full application. The recommended fix is to break it up into several tools, each paired with a widget that has a narrow focus. Selection belongs to a picker, and display belongs to a chart. This guidance to keep widgets small and limited to one purpose comes from the `build-mcp-app` skill in the `mcp-server-dev` plugin.